An unstyled video interface and memory leaks after a component unmounts are two problems that can affect apps using Zoom's ready-made video components. Unstyled UI results from not importing `videosdk-zoom-ui-toolkit.css`. Leaks are prevented by always calling `destroy()`, as in `uitoolkit.destroy()`, when the component unmounts. The Zoom plugin in Anthropic's knowledge-work-plugins repository gives both warnings about the Zoom Video SDK UI Toolkit among the common gotchas of its pre-built video UI guide.